**Do SCIM-provisioned groups show up in the Compliance API?**

Yes. Groups provisioned through SCIM (System for Cross-domain Identity Management) can be listed with their members, and so can role-based access control (RBAC) groups. The same set of calls also reveals which organizations are linked to a Claude Enterprise organization, which people belong to each one, and which roles are defined there. Together these calls are the directory endpoints of the Claude Compliance API.